A developer of a podcast show-notes generator wrote a cleanup routine for a case they feared: the opening request carries eight messages, the sixth is malformed, and a half-started job is left behind working from the first five.

That case does not arise in Claude Managed Agents. When a session is created with `initial_events`, the array of events sent at creation time, validation is all-or-nothing. If any one event fails, the entire request is rejected and no session is created. There is no session holding the five earlier messages and no partial agent run to stop.

The cleanup routine for this validation failure can therefore go. The error handler needs only to correct or drop the offending event and submit the full create request again, for example through `client.beta.sessions.create()` in the Python SDK, with all the intended events in the list.